**Design note: one summarization service, two request paths**

A team summarizes documents with `claude-opus-5-5` on the Claude API. Users can ask for a summary on demand, and a nightly job submits the backlog as a batch. This note records how each path handles refusals.

**On-demand path.** These requests use server-side fallback, a beta feature. With the `server-side-fallback-2026-07-01` beta and a `fallbacks` field on the request, the API retries a refused request on another model and sends back a single response. The team chooses its entries from the permitted targets, which it looks up by retrieving the model with the same beta attached:

```text
GET /v1/models/claude-opus-5-5
```

The `allowed_fallback_models` field of the result lists the models that may appear in `fallbacks`.

**Nightly path.** Batch requests cannot carry `fallbacks`. The damage is not limited to the offending item: one request with the field causes the API to reject the entire batch with a 400 `invalid_request_error` of this form:

```text
requests[{index}] (custom_id='{custom_id}'): The `fallbacks` parameter is not supported for batch requests.
```

**Decision.** The two paths shared a request builder, so the builder now adds `fallbacks` only when the on-demand path calls it. A check before submission confirms that no batch item has the field. If a batch is rejected anyway, the fix is to strip `fallbacks` from its requests and submit again.

**Consequence.** Because server-side fallback does not apply to batches, the API does not retry a refused batch item on another model. The nightly job owns that work: it collects the refused requests and retries them itself.